"What stays behind after one of these calls?" a new teammate asks the author of a board game rules helper. The app sends a player's question with a JSON shape for the answer, and it also has a dice-rolling function whose arguments are checked exactly.

Both pieces belong to structured outputs on Claude Platform, whose eligibility for zero data retention (ZDR) is qualified, and restrictions apply to Covered Models. The prompts are not stored, and neither are Claude's outputs. One item is cached: the JSON schema, kept for up to 24 hours counted from its last use.

The dice function falls under the same terms. Strict tool use, switched on with `strict: true` on a tool, goes through the same grammar pipeline as JSON output. The teammate's notes should record the schema cache, the 24-hour window and the Covered Models restrictions together.